**Q: When a user leaves my Zoom Video SDK session in Flutter, I assume I should remove the event listeners too, or callbacks could double up when they come back. Is that correct?**

Correct. The Video SDK Flutter 5-Minute Preflight Runbook from the partner-built Zoom plugin in anthropics/knowledge-work-plugins says to remove listeners to avoid duplicate callbacks on rejoin.

Listener removal is one part of the runbook's cleanup step. The app should also leave or end the session and release its helper and client resources. That step, titled "Confirm Cleanup + Upgrade Posture", covers upgrades as well: before deployment updates, re-check SDK version compatibility. One of the runbook's quick probes tests the cleanup by confirming that leave/rejoin works without leaked listener or stream state.